Datadog Agent Observability is an AI observability product from Datadog. It has a listing on the Claude Marketplace under the category "AI Observability" and carries the label "Powered by Claude". Datadog's pitch for the product is a single line: "Ship and run production-grade AI agents with confidence across your entire app stack." That claim covers two stages of an agent's life, shipping it and then running it, and it names the whole application stack as the scope.